**Q: Google Cloud, Anthropic managed: where do the project and workspace go when archiving a Managed Agents deployment?**

Both go in the URL path. On Google Cloud (Anthropic managed), the archive request for a Managed Agents deployment (beta) is sent to `claude.googleapis.com`, with the project and the workspace ID placed ahead of `/invoke/v1/deployments/...`:

```bash
curl https://claude.googleapis.com/v1/projects/$ANTHROPIC_GOOGLE_CLOUD_PROJECT/locations/global/workspaces/$ANTHROPIC_GOOGLE_CLOUD_WORKSPACE_ID/invoke/v1/deployments/$DEPLOYMENT_ID/archive \
    -X POST \
    -H 'Content-Length: 0' \
    -H 'anthropic-version: 2026-10-21' \
    -H 'anthropic-beta: managed-agents-2026-04-01' \
    -H "Authorization: Bearer $(gcloud auth application-default print-access-token)"
```

The location segment here is `global`. The bearer token comes from `gcloud auth application-default print-access-token`, and the POST has no body, hence `Content-Length: 0`. Unlike the Claude Platform on AWS request, this one does not pass the workspace through an `anthropic-workspace-id` header.